How do you notice a prompt cache miss on the Claude API if you have not turned on cache diagnostics, the feature that compares consecutive requests? You have one clue, a token count falling to zero, and it cannot tell you whether a tool moved, the system prompt changed or a message was edited. The count to watch is in the response's usage data, under `usage.cache_read_input_tokens`.